Where you put the idle limit back after rolling back self-hosted Claude Managed Agents depends on how you deploy. Either way, start by copying session files worth keeping, because `/workspace` content in sessions beyond the limit can be deleted minutes after it applies. Then take the value you recorded before disabling idle cleanup and open the configuration of the currently running release. On Docker Compose, it goes into `CMA_SANDBOX_WORKSPACE_KEEP` in `.env`. On Kubernetes, it goes into `dispatcher.retentionDays` in the sandbox values files.